Halfway through setting up a webhook-started self-hosted sandbox demo from Anthropic's claude-quickstarts repository, Lucia, a junior DevOps engineer, is asked for an ID beginning with `env_` and has no idea where it went.

It is in `claude-lock.json`, which `ant apply .` writes in `managed-agents/self-hosted-sandboxes/webhook-demo/`. The lockfile records each resource under the path of the file that declares it. The environment is declared in `environments/webhook-demo.yaml`, so its ID comes out with:

```sh
jq -r '.resources["./environments/webhook-demo.yaml"].id' claude-lock.json
```

The agent's ID follows the same pattern, using `./agents/webhook-demo.md` as the lookup path. Lucia also needs an environment key. She mints one for that environment in the Console under Environments, then the environment itself, then Keys. In the Vercel demo, both values become environment variables: `ANTHROPIC_ENVIRONMENT_ID` and `ANTHROPIC_ENVIRONMENT_KEY`.